# Questions administrators ask before routing Claude for M365 telemetry

**Can we send the add-ins' audit trail to our own SIEM?**
Yes. Claude for Excel, PowerPoint, Word, and Outlook can route audit telemetry to an OpenTelemetry (OTEL) collector that you operate, and from there you can feed a SIEM or observability platform. The trail includes prompts, tool inputs and outputs, and document references, and you control its retention and encryption.

**Which deployments qualify?**
Claude Enterprise organizations qualify. So do direct-provider deployments on Amazon Bedrock, Google Cloud Vertex AI, Microsoft Foundry, or an LLM gateway.

**Does the way users sign in affect which web tools can show up?**
It does. Web fetch, the tool that retrieves a web page, runs only with a Claude account sign-in. Web search runs with a Claude account sign-in and on a listed set of third-party platform connections.

**How much of a mailbox can Claude for Outlook read?**
That turns on Microsoft Graph consent. If consent has not been given, the add-in's own tools read just the email or event that the user has open. Once it has been given, those tools can read mail and calendar entries from anywhere in the user's own mailbox and calendar, and they can look up other people's free and busy times. Mail and calendar content that Claude reads with a tool can reach the collector as tool output. For a collector delivered by an administrator-managed settings document, that happens only when the tool outputs category is selected and traces are turned on.